**Q: In TypeScript I planned to pass just my telemetry variables as `options: { env: otelEnv }` to the Claude Agent SDK. That gets added to the existing environment, right?**

It doesn't. In the TypeScript SDK, `env` replaces the inherited environment, so passing only `otelEnv` drops `PATH`, `ANTHROPIC_API_KEY`, and other variables. Spread `process.env` first:

```typescript
import { query } from "@anthropic-ai/claude-agent-sdk";

const otelEnv = {
  CLAUDE_CODE_ENABLE_TELEMETRY: "1",
  CLAUDE_CODE_ENHANCED_TELEMETRY_BETA: "1",
  OTEL_TRACES_EXPORTER: "otlp",
  OTEL_METRICS_EXPORTER: "otlp",
  OTEL_LOGS_EXPORTER: "otlp",
  OTEL_EXPORTER_OTLP_PROTOCOL: "http/protobuf",
  OTEL_EXPORTER_OTLP_ENDPOINT: "https://collector.example.com:4318",
  OTEL_EXPORTER_OTLP_HEADERS: "Authorization=Bearer your-token",
};

for await (const message of query({
  prompt: "List the files in this directory",
  options: { env: { ...process.env, ...otelEnv } },
})) {
  console.log(message);
}
```

This configuration exports all three OpenTelemetry signals to your collector. The beta variable is required for traces, which are in beta, while metrics and log events work without it.